**Worked example: a teacher's closing conversation with Claude**

Marta teaches secondary-school history and has reached the end of the Claude Academy course "AI Fluency: Framework and Foundations." The final exercise asks her to discuss the course and the AI Fluency Framework with Claude, and that discussion doubles as the lesson's reflection. She takes a copy of the framework from https://ringling.libguides.com/ai/framework and uploads it to Claude.

Her first message adapts one of the course's suggested starters: "I've just completed a course on AI Fluency covering Delegation, Description, Discernment, and Diligence. Let's discuss how these competencies might apply to my job as a history teacher."

She steers the talk to Delegation, the competency of choosing which work to do with AI and which to do on her own. She lists her weekly tasks and decides to brainstorm discussion questions with AI while choosing her units' themes herself. The choice rests on her knowledge of the subject and her classes, which matches the framework's point that a person's expertise and judgment stay at the foundation of effective AI collaboration. It also reflects the course's claim that the strongest results come when humans and AI build on each other's strengths.

Marta then pastes in an exercise she completed earlier in the course and asks Claude to analyze it with her so she can improve her competencies. She follows up by asking which of the four she seems to grasp well and which need more development. One suggested topic she saves for another day: how the framework might evolve as AI capabilities advance.